**How to build the list of expected CAs for a Claude Enterprise MCP tunnel**

When a compromise response calls for a check of an MCP tunnel in Claude Enterprise, the engineer who runs the stack produces a list of certificate authority (CA) fingerprints that should appear on the tunnel. Build it in this order.

1. **Print a fingerprint for every install of the tunnel.** Include installs that are stopped and installs that share a cluster or host. On Helm, use each install's own name and cluster context. On Docker Compose, use each install's own deployment directory.
2. **Account for added hosts.** A host that was added to the tunnel uses the CA of its first host.
3. **Add an old CA after a troubled replacement.** The fingerprint command doesn't show everything, because the proxy can use an old CA that it doesn't print. If a CA replacement failed or is unfinished, or a CA was lost, and any proxy might still serve the old server certificate, copy the old fingerprint from your records. Proxies on added hosts count.
4. **Add an old CA after a blank or unmatched result.** Ask the Owner to look up each printed fingerprint under **Certificates** on the tunnel's page. If an install that has ever connected to this tunnel prints nothing, or prints a value that the Owner can't find there, add the old fingerprint from your records.
5. **Add the new CA after a rollback.** If you returned to the old CA and a proxy, on an added host or elsewhere, might still serve a certificate from the new CA, list the new fingerprint too.

Give the finished list to the Owner.